A home-cleaning app's platform team pulls several kinds of data from Anthropic's Compliance API without trouble, but the calls for Claude Enterprise security results get throttled first. The developer had budgeted for a single quota covering everything.

Two limits apply to the Security posture endpoint, `GET /v1/compliance/organizations/{organization_id}/security_posture`. One is the rate limit shared across the Compliance API, and the other is a lower limit that belongs to this endpoint. Using up either one produces a 429 with `error.type` of `rate_limit_error`, so these calls can be refused while the shared limit still has room.

The status code alone does not identify the limit, but `error.message` says which one was used up. Log that message to see whether to slow down all Compliance API traffic or only the Security posture calls. Before sending the request again, wait for the time given in `retry-after`.